**What files should come out of the Clinical Trial Forecast simulation step?**

Five deliverables, according to the simulation brief in Anthropic's Clinical Trial Forecast skill (anthropics/life-sciences). They all go in the same directory as the parameter sheet `params.json`:

- `simulate.py`, the simulation program
- `results.json`, its output
- `figures/*.png`, the plots
- `sim_report.md`, the simulation chapter of the report
- `run_log.txt`, the record of what was run

The brief does not list the keys that `results.json` must contain. For those it points the agent to the separate sim_build instructions.